**Which call owns which setting? Sorting Managed Agents options in C#**

Claude Managed Agents (beta) spreads its configuration over three creation calls in the Anthropic C# SDK. Knowing which call owns a setting tells a developer where to look and when the choice is made.

**`client.Beta.Environments.Create` owns networking.** Its `Config` is a `BetaCloudConfigParams` whose `Networking` property takes a `BetaLimitedNetworkParams`. That type offers `AllowedHosts`, `AllowPackageManagers` and `AllowMcpServers`, and each stays unset unless the job calls for it.

**`client.Beta.Agents.Create` owns identity and behavior.** It receives `Name`, the `System` prompt, the `Tools` list and the `Model`. The returned agent has an `ID` that sessions refer to.

**`client.Beta.Sessions.Create` owns the per-session choices.** Async tools, mounted files and the spending cap are set here.

```csharp
var environment = await client.Beta.Environments.Create(new()
{
    Name = "report-env",
    Config = new BetaCloudConfigParams { Networking = new BetaLimitedNetworkParams() },
});

var agent = await client.Beta.Agents.Create(new()
{
    Name = "Report Builder",
    Model = new BetaManagedAgentsModelConfigParams { ID = "claude-opus-5-6" },
    System = "You summarize data files into short reports.",
    Tools = [toolset], // agent toolset defined beforehand
});

var session = await client.Beta.Sessions.Create(new()
{
    Agent = agent.ID,
    EnvironmentID = environment.ID,
    AsyncTools = new BetaManagedAgentsSessionAsyncToolsEnabledParams(),
    Resources = [new BetaManagedAgentsFileResourceParams { FileID = meta.ID }],
    Budget = new() { MaxListCost = new() { Amount = "2500", Currency = "USD" } },
});
```

In the last call, the `AsyncTools` value enables async tools for that session. `Resources` mounts a file uploaded earlier, with `meta.ID` being its file ID. `Budget` caps the session at $25.00, since the amount is in cents, and it has a hard deadline: a session created without a budget cannot receive one afterwards.